Share is the control in Claude Design that opens a design to other people, who can't open it until it has been shared. Click Share, add teammates such as a brand lead and a growth lead, and give them edit access. They can then work on the design with you directly in Claude, either editing it themselves or leaving a comment that asks Claude to make the change.